What has to change in an existing Claude Messages API call so that it reports short progress lines while Claude thinks? It must become a streaming call if it isn't one already. The `display` key inside `thinking` must hold the value `"titles"`. And every request, not just the first, must send `thinking-display-titles-2026-12-01` as a beta header. With all three in place on a Claude 4 or later model, the call is set up for the beta feature known as thinking titles.